**Q: Nobody can read hundreds of thousands of agent messages. How does Curative audit them?**

Curative, a health insurer that runs negotiating agents on Claude, recommends three practices for that volume. The first is to log everything. The second is to put a judge agent on every outbound message; for Gwen, Curative's provider-contracting agent, the judge runs on Haiku and reads each communication before it is sent. The third is to have Claude Code sample the runs. At Curative, CEO Fred Turner does this every few days with a prompt to sample the last 10,000 runs, flag anything weird, and open a PR (pull request) to fix it.